**`teammateMode` persists after a `/config` change**

In Claude Code, `teammateMode` is the setting shown as **Teammate mode** in `/config`, and it governs whether agent team teammates start in-process or in split panes. `/config` saves your choice to user settings. After you select `in-process`, for example to get past a deny rule that can't be handed to a split-pane teammate, later sessions that take `teammateMode` from your user settings start teammates in-process too. To go back to split panes in a later session, set **Teammate mode** to `auto`, `tmux`, or `iterm2`, whichever you used before.